Granting access levels through single sign-on on a self-hosted Claude Managed Agents server can follow group membership, a fallback, or a mix of the two. Group-based access is written as `group` and `role` pairs in the `roles` field of an `auth.issuers` entry, which describes one OpenID Connect issuer. The fallback is `default_role`, and it is appropriate only when every person able to obtain a token for that audience should be let in. Both fields start with no value, and an entry has to set one or both. The possible roles are `user`, `developer` and `admin`.